**Production reaches Claude through our internal gateway, but it's easier to run the preserved-thinking self-test straight from my laptop. Does the route matter?**

Yes. Send the `drop_block_probe.py` self-test along the same network path that production uses. The self-test confirms that the Claude API's prefix check on thinking blocks, for models such as Claude Fable 5.2, is running and reporting, and it relies on the `anthropic-beta` header and the `block_binding` field arriving intact. A gateway or proxy sitting between your harness and the API can strip either one. A direct run from your laptop bypasses that layer, so it could pass while requests through the gateway lose the controls. Routed through the gateway, the same stripping shows up as `NOT WIRED`.